**Shortcuts in Claude in Chrome**

A shortcut in Claude in Chrome is a saved workflow. The user creates one by clicking the shortcut icon below a successful prompt, such as a metrics pull that covers everything needed. A saved shortcut can be given a schedule for when the workflow should run next. It can also be triggered manually by typing "/" and selecting it. All paid plan users have access to the extension.